**Stopping gateway requests from reaching cloud metadata**

To keep outbound calls from being steered to a cloud metadata endpoint, the gateway looks up the hostname, rejects link-local and cloud-metadata addresses, and locks the connection to the IP it resolved. Loopback and `0.0.0.0` are rejected too unless the default is changed, while RFC 1918 private addresses pass, since identity providers and OTLP collectors often use them. This mechanism is the SSRF (server-side request forgery) guard of Claude apps gateway. Its reach is limited to identity provider calls, OTLP collector calls and upstreams set to `provider: anthropic`.